`span.outcome_evaluation_end` marks the point in a Claude Managed Agents (beta) session where the grader has finished scoring one iteration of an outcome against its rubric. Its payload includes `outcome_evaluation_start_id`, `outcome_id`, `iteration`, `result`, `explanation` and `usage`. The `result` field drives what happens next and takes one of five values: `satisfied`, `needs_revision`, `max_iterations_reached`, `failed` or `interrupted`.